**Three lines that customer-inquiry-intake draws**

The customer-inquiry-intake skill in the Claude for Manufacturing plugin processes customer requests for quotation. In three places it separates an action it permits from a nearby one it forbids.

| Area | Permitted | Not done |
|---|---|---|
| Tolerances | Applying the drawing's stated general tolerance to a feature with no callout, citing the note | Assigning a tolerance from what is typical |
| Geometry | Classifying what the package holds | Building anything, or relabelling a line to a path it is not |
| Bid/no-bid | A provisional recommendation | Asserting a no-bid as a decision |

**Reading against inferring.** Claude reads a drawing in full: every dimension and tolerance with view and zone, datums as the drawing identifies them, and key characteristics by label. How each value was obtained is stored in the `specs` entry's `reading_basis`, which takes one of `printed_callout`, `general_note`, `from_text` or `unreadable_flagged`.

**Classifying against building.** A geometry path is a label for the kind of shape information that arrived for a line. When the plant has run a part before and a new revision comes in, the label is `C2`, the path for a drawing, because the drawing is the geometry. The previous revision's routing and actuals serve the quote-build skill as history. They are neither a model to adapt nor a starting point for pricing, since a routing written for another revision is superseded.

**Recommending against deciding.** Claude does not hold its bid or no-bid recommendation until the customer responds. It gives one straight away and identifies which open question would change it. Later answers go back in at the extraction step, not at scoring, and Claude then re-scores the inquiry and states what moved.